# Briefing: The Backend's Role in the Zoom Plugin's Android Meeting SDK Architecture

**Subject.** Anthropic's knowledge-work-plugins GitHub repository includes a partner-built Zoom plugin for Claude, and that plugin documents an architecture for Android apps built on the Zoom Meeting SDK. One part of the design is a backend signing service.

**What the backend does.** Its job is issuing short-lived signatures/JWTs (JSON Web Tokens).

**Where it sits.** The plugin's reference flow places a Backend Signature API third of four stops. The flow begins at the Android UI, passes to the App Meeting Service, reaches the Backend Signature API, and finishes at the Zoom Meeting SDK.

**What each stop is paired with.** In the plugin's diagram, token/role policy is listed under the Backend Signature API. The other three stops carry different items: user actions under the Android UI, a session state store under the App Meeting Service, and meeting callbacks under the Zoom Meeting SDK.

**Why the design is split this way.** The plugin's guide separates the app into UI, orchestration, SDK facade and backend signing layers, and it gives three reasons:

- The SDK secret stays server-side.
- The UI is prevented from owning auth/security logic.
- A deterministic retry policy becomes possible when joining or starting a meeting fails.

The first two reasons concern security: the secret stays on the server and auth/security logic stays out of the interface. The third concerns failure handling for join and start.